A recipe app generates meal plans by calling the Claude API from its server with an API key. The team wants last month's requests and replies as a regression test set, but the server never saved them. A developer notices that the company has the Compliance API enabled and hopes to download the history there.

That will not work. The Compliance API on Claude Platform does not include prompt text or model responses from Claude API workloads authenticated with an API key, nor from Claude Console. Its content endpoints, which cover chats, files, projects, project attachments and session transcripts, serve Claude Enterprise data only.

One exception exists: a flagged message that the Safety Cases API returns. That covers flagged messages and does not supply a general history. The recipe team has to collect its test set some other way, for example by having the server record its own requests and replies.